**Q: I'm new to Claude Code plugins and want to read the instructions behind `/code-review`. Where do they live?**

The `/code-review` command belongs to the code-review plugin in Anthropic's GitHub repository anthropics/claude-plugins-official. It is defined in one Markdown file, `plugins/code-review/commands/code-review.md`. The file opens with frontmatter, a block of settings between `---` lines, and two of those settings are:

```
description: Code review a pull request
disable-model-invocation: false
```

So the command's description is "Code review a pull request", and `disable-model-invocation` is set to `false`. The frontmatter also holds an `allowed-tools` list. Below it, the body of the file gives Claude numbered steps to follow, beginning with the instruction "Provide a code review for the given pull request."